**A Claude config scored a hair under my quality threshold in the subset run of my latency sweep. Toss it?**

Not for a hair. The quick first pass, which runs configurations (model, effort and thinking combinations) on a subset of eval tasks, removes only clear losers. There are two ways to be one:

- Quality falls under the bar by more than the margin you wrote down beforehand, for example the quality noise plus a few points.
- It is slower than another configuration by more than the noise, and it has neither better quality nor lower cost than that one.

Noise is the gap between two side-by-side runs of your current setup. A shortfall inside the margin doesn't meet the first test, so that configuration isn't dropped on quality.